**Claude sent back a `tool_use` block instead of an answer. Does the API run my function for me?**

With a user-defined tool in a manual loop, it does not. A user-defined tool is one that you describe to the Claude API with a name, a description and a JSON Schema for its inputs. When Claude decides to use it, the response contains a `tool_use` block, and your code has three jobs:

1. Execute the tool with the input Claude provided.
2. Send the result back in a `tool_result` message.
3. Continue the conversation.

For a `get_weather` tool called with `{"location": "Paris"}`, you look up the Paris weather yourself, return it as the `tool_result`, and make the next request. The SDK Tool Runner (beta) differs, since it executes your tool functions automatically whenever Claude requests them.